Filesystem is an extension listed in the Claude plugin marketplace at claude.com/marketplace/plugins/filesystem. Its listing carries the tagline "Let Claude access your filesystem to read and write files." Once it is added, Claude can interact with the user's local filesystem, meaning the files and directories on the user's own machine, and can read and write those files directly.